Rewriting prompts is not required when leaving Claude Opus 4.7 for Claude Opus 4.8, since the unchanged prompts perform well on the newer model, which is notably strong at memory tasks, vision, knowledge work and long-horizon agentic work. Active experimentation belongs with the setting that trades capability for speed and lower cost. That setting, effort, probably matters more for Claude Opus 4.8 than it did for any earlier Opus model.